The previous revision of the Sentry triage Managed Agents quickstart works, according to the current README, for scheduled triage in a Sentry organization that rejects user-bound OAuth tokens. It ran `sentry-cli` in the sandbox against Sentry's REST API, which accepts `Bearer` for org auth tokens. It used an `environment_variable` vault credential instead of MCP. That revision's README can be read from git history:

```bash
git show 97c825e:managed-agents/sentry/README.md
```